**Users of my Claude API app sometimes attach images and sometimes edit an earlier message. Do I lose my big cached system prompt each time?**

You keep it. The prompt cache has three tiers (tools, system, messages), and a change to message content only ever invalidates the last one. Image changes behave the same way: the messages cache is lost, while the cached tool definitions and system prompt remain valid. `tool_choice` is in this group too, so you can set it differently on each request without losing the tools and system cache. It isn't entirely free, though. Each of these changes still invalidates the messages cache, which matters more when the conversation history is long.